A product manager asked the legal team whether a planned loyalty feature means changing the privacy policy. He gets back a one-topic memo and wants to know how to read it.

The memo follows the direct query template of the policy-monitor skill, from the privacy-legal plugin in the GitHub repository anthropics/claude-for-legal. Direct query mode checks one described practice against the policy, and the output begins:

```markdown
# Privacy Policy Check: [Proposed practice in one line]

**Bottom line:** [POLICY UPDATE REQUIRED / ADVISABLE / NO UPDATE NEEDED]
```

Four sections follow. "What's covered" briefly lists what needn't change. "What's missing" gives each gap, why it matters for a legal, reputational or consistency reason, and suggested language. "What conflicts" sets the policy against the practice. "Timing" says when to update. He starts with the bottom line, then checks the timing against his launch date.